**Using AWS credentials to create a Verification Portal link**

With an AWS access key ID, secret access key, session token, region and workspace ID at hand, a developer on Claude Platform on AWS can generate a Verification Portal link for a user profile's end customer. Curl's `--aws-sigv4` option signs the POST, `--user` carries the key pair, and a header carries the workspace ID:

```bash
curl https://aws-external-anthropic.$AWS_REGION.api.aws/v1/user_profiles/$USER_PROFILE_ID/enrollment_url \
    -X POST \
    -H 'anthropic-version: 2026-10-21' \
    --aws-sigv4 "aws:amz:$AWS_REGION:aws-external-anthropic" \
    --user "$AWS_ACCESS_KEY_ID:$AWS_SECRET_ACCESS_KEY" \
    -H "x-amz-security-token: $AWS_SESSION_TOKEN" \
    -H "anthropic-workspace-id: $ANTHROPIC_AWS_WORKSPACE_ID"
```

The endpoint being called is Create Enrollment URL in the beta User Profiles API. Claude API integrations need an action URL instead.